In the guide "Using LLMs to secure source code," dated May 27, 2026, Anthropic stated its belief that it is getting easier for models to find and exploit vulnerabilities in code. It concluded that the work of defenders is to find and fix the vulnerabilities in their code before adversaries exploit them. Anthropic described this work as "critical and high stakes" and said that, done right, it is "the start of a larger, more hopeful shift" toward fixing vulnerabilities before attackers exploit them.